A K-12 organization or a Claude for Teachers user can't give an installed artifact app full access to the computer, and may find that installing such apps is off or unavailable altogether. An organization with a HIPAA-ready configuration doesn't get these apps at all. Both limits apply at the beta launch of the Claude Desktop feature for turning artifacts into desktop apps, which is called Install as app.